Once a request to put an agent on a cron schedule succeeds in Claude Managed Agents (beta), the response echoes the schedule and adds state. An example response shows `"status": "active"` and `"paused_reason": null` at the top level. Inside `schedule`, the `type`, `expression` and `timezone` reappear, joined by `"last_run_at": null` and an `upcoming_runs_at` list of next fire times. What came back is a deployment object, recognizable by an `id` with the `depl_` prefix, as in `depl_01xyz`.